`/ip-legal:fto-triage` is the command that runs the freedom-to-operate triage skill in the ip-legal plugin of Anthropic's claude-for-legal repository. It takes an optional description of the product, process or feature together with the jurisdictions, as in the skill's own example:

```
/ip-legal:fto-triage "an on-device speech recognition model for consumer wearables, US launch first"
```

The description can be reduced to just the subject, or left off entirely, and the skill then asks for the details it needs.